DynamicWhere.ex is a plugin in the Claude marketplace that shares its name with the .NET library it supports. The library handles dynamic filtering, sorting, paging, joins and grouping on Entity Framework Core. According to its marketplace listing, the plugin helps Claude write correct C# and JSON for that library.